Claude Science differs from general AI assistants, according to Anthropic, in that it manages compute environments, generates interactive artifacts and saves provenance, the record of how a result was made, on every result. Anthropic says that general assistants can discuss and write about scientific topics, but they typically can't run a pipeline, navigate scientific databases, orchestrate cluster jobs or keep track of what happened in a previous session.